At a podcast hosting startup, an engineer needs one agent that can call every tool on the episode-management MCP server, so he can check the authorization setup end to end. He is tempted to leave that all-access account in place for next time.

For a self-hosted Claude Managed Agents deployment whose workload authorization grants are accepted by a Keycloak realm, this is the test agent. Its user is created like any other agent's:

1. Add a user with no group.
2. On **Role mapping**, assign the role of every scope.
3. On **Identity provider links**, link the deployment's provider, with the agent ID as **Username** and the grant's `sub` as **User ID**.

Delete that user after any testing. Whoever can start the test agent's sessions has every scope for as long as the user exists. When tests need repeating, add the user again with the same steps.